**I don't want Claude Code auto-updating under the Agent Proxy. I was going to set the disable-nonessential-traffic variable on its account. Right approach?**

That's the wrong switch here. For the `agent-proxy` account that runs Claude Code's self-hosted Agent Proxy (public beta), `CLAUDE_CODE_DISABLE_NONESSENTIAL_TRAFFIC` should stay unset. Automatic updates do need to be off, and the setting for that is `DISABLE_AUTOUPDATER`. Put this in that account's `~/.claude/settings.json`:

```json
{
  "env": {
    "DISABLE_AUTOUPDATER": "1"
  }
}
```

Be sure to edit the file in the `agent-proxy` account's home folder, not the one under your own login, because the setting is meant for the proxy's dedicated Claude Code install.